# Dialogue: an identity administrator and an engineer draft an issuer entry

Mira runs the company's OpenID Connect provider. Tomas operates a self-hosted Claude Managed Agents server, which accepts tokens from the issuers listed in `auth.issuers`. That list has no default.

**Tomas:** An entry needs `name`, `issuer_url`, `audiences`, and then `roles`, `default_role`, or both. I'll name it `corp`. The label appears in log lines and is recorded as part of each resource's creator.

**Mira:** Copy `issuer_url` from a token's `iss` claim, character for character. For `audiences`, could you list our chat app's client ID? People already hold its tokens.

**Tomas:** Do those tokens go anywhere else?

**Mira:** To two other services.

**Tomas:** Then no. `audiences` lists the allowed `aud` values, and the server would accept those tokens from anyone holding one. Use a dedicated audience. Can anyone get its tokens who shouldn't have access?

**Mira:** Contractors can.

**Tomas:** So I skip `default_role`, which assigns a role to callers whose groups match nothing in `roles`.

**Mira:** Identify people by `email`?

**Tomas:** `subject_claim` defaults to `sub`. With a claim other than `sub` or `oid`, the agent tokens from the server's agent identity feature omit `actor_sub` and `actor_iss` while `stable_subject` stays at `false`. Setting `true` vouches that a person's value never changes or passes to someone else, and the server doesn't check.

**Mira:** We reissue addresses. Keep `sub`.

**Tomas:** Last, terminal login. `login_client_id` names its application, and only one issuer may set it. `login_scopes` depends on it and defaults to `[openid]`.

```yaml
auth:
  issuers:
    - name: corp
      issuer_url: https://login.example.com
      audiences: [cma-api]
      roles:
        - group: agent-builders
          role: developer
      login_client_id: cma-terminal
```